Sixty-four characters for the label and 1,024 characters for the explanation: those are the ceilings that an author works within when identifying an Agent Skill for Claude. The explanation may be short, but leaving it blank breaks the rules, and so does putting an XML tag into either value. Neither value is optional. They are written as YAML in the frontmatter of the Skill's `SKILL.md` file, the shorter one under the key `name` and the longer one under the key `description`.